Rotating a key does not cost a Compliance API integration its place in the Activity Feed, because cursors survive key rotation. To continue, take the `first_id` from a previous response and build a GET request like this one:

```text
GET https://api.anthropic.com/v1/compliance/activities?limit=5000&before_id={first_id}
x-api-key: $ANTHROPIC_COMPLIANCE_ACCESS_KEY
anthropic-version: 2026-10-21
```

The key travels in the `x-api-key` header, the version header is set to `2026-10-21`, and `limit=5000` sets the page size. Such a request, resuming from a stored cursor through `before_id`, is a cursor-driven incremental read.